Priya administers Claude Code for a company that reaches its models through Amazon Bedrock. A developer wants to run a vulnerability scan, and Priya has confirmed that the model in his session works. She wonders whether the scan will ask for any other model that their account can't use.

It might. In the Claude Security plugin for Claude Code, the main agents run on the session's model, but a few supporting steps use the `sonnet` alias, a short name that resolves to a model version. On a third-party provider such as Amazon Bedrock, Google Cloud's Agent Platform, or Microsoft Foundry, that alias can resolve to a different version than it does on the Anthropic API.

If the account can't use that version, Priya pins the model versions for the deployment, and she includes `ANTHROPIC_DEFAULT_SONNET_MODEL` among the values that she pins.